A product manager is drafting a proposal that depends on the company's data warehouse, and she wants to speak with whoever truly understands it. She has no name to start from.

The Glean plugin for Claude has a skill called find-expert, which finds subject matter experts on a topic, technology or internal system. It does so by combining real expertise signals of three kinds: code contributions, document authorship, and meeting or discussion activity. For her question, those signals would be who has contributed code to the warehouse, who has written documents about it, and who has been active in meetings or discussions on it. With the Glean plugin added to Claude, she names the data warehouse and asks who the experts are.